A freelance wedding photographer has no checkout page. When a couple books her, she wants to send them a link that they can pay through, check on that link afterwards and, at the end of the season, see all such links together. She takes payments with Mollie and asks whether an AI agent has tools for this.

Three tools in the Mollie MCP server concern payment links: `CreatePaymentLink`, `GetPaymentLink` and `AggregatePaymentLinks`. They appear in the tool list on Mollie's plugin page in the Claude marketplace, whose listing describes the server as turning the Mollie API into a toolkit that AI agents can use. The names line up with her three tasks, which are creating a link, getting one and aggregating several. To use them, she goes to `https://claude.com/marketplace/plugins/mollie` and chooses "Add to Claude."